Priya runs a three-person software shop that builds reporting tools for freight brokers. She has an ordinary customer account with Anthropic, belongs to no special program, and wants to know the strongest model she can actually call.

Anthropic's changelog entry "Claude Fable 5 and Claude Mythos 5" answers her question as of that announcement. It calls Claude Fable 5 "a Mythos-class model that we've made safe for general use, and the most capable model we have opened to all customers." That ranking is Anthropic's own claim, and it describes the lineup at the time Fable 5 was announced.

To use the model, Priya needs its model ID, the exact string that identifies a model in a request to the Claude API:

```
claude-fable-5
```